**Q: Is there a record when someone turns security scanning of skills and plugins on or off for our Claude organization?**

There is. The Compliance API lists it through `GET /v1/compliance/activities` as part of a `ClaudeOrganizationSettingsUpdated` activity. In that activity's `updates` array, the entry with `type` set to `claude_ai_skill_plugins_scanning_enabled` records a change to the organization's skill and plugin security scanning setting.

```json
{
  "type": "claude_ai_skill_plugins_scanning_enabled",
  "previous_value": true,
  "current_value": false
}
```

The `previous_value` field gives the earlier state and `current_value` gives the new one. Each is optional and holds a boolean or null. A single type covers the scanning setting for skills and plugins, while skill sharing changes use other types such as `claude_ai_skill_sharing_enabled`.